**Our team style is camelCase. Can my hill-climb rows say `latencyS` and `toolCalls`?**

No. In `results.jsonl` for the `/claude-api hillclimb` loop, which scores a Claude app on a fixed eval round after round, performance keys are read by exact name. Spell them `latency_s`, `tool_calls` and `web_searches`:

```json
{ "case_id": "case_17", "rep": 0,
  "latency_s": 12.4,
  "tool_calls": 2, "web_searches": 1 }
```

The leniency you do get covers the case identifier, which the report's input adapter accepts as `prompt_id`, `id` or `case_id`; this excerpt uses the third spelling. That flexibility doesn't extend to perf keys, so convert those names in your runner before it appends each row.